Removed, moved, or left where it is: any of these three can happen to a working tree after a session finishes in a Claude Code self-hosted environment (public beta on Team and Enterprise plans). The runner makes no promise that the folder stays or disappears. The folder in question is the one your `checkout` hook, the script replacing the built-in clone and fetch, fills at `CLAUDE_RUNNER_CHECKOUT_PATH`.